**Unbilled blocks, possibly higher cost**

Do you pay for invalid thinking? On the Claude API, it depends on where the blocks end up. When a request to Claude Opus 5.5 fails the prefix check (its `system`, `tools`, or earlier messages changed) and gets no error, the failing thinking blocks reach the model and are billed. When the API removes those blocks instead, there is no charge for them, although the removal can still cost more. Removal is what you get from the value `"drop_block"` of `thinking.block_binding.prefix_mismatch_behavior`, available through the beta header `thinking-binding-controls-2026-08-01`.